**Several of our Atlas domains need the same type definitions. Can they be defined once and shared?**

They can, through a shared library. In Timebase Atlas, a library holds reusable definitions that several domains import. The Timebase Atlas plugin on the Claude marketplace includes a component named `build-library` for this purpose, and it can either create a new shared library or extend an existing one. According to the plugin's listing, the reusable contents of such a library are entity types, properties, data types, enumerations, relationships and functions. Your domains then import the library to use those definitions.